**Decision guide: connecting an AI agent to a bank's systems**

Adopting AI agents is not the real challenge for most organizations, according to Anthropic's article "Building AI agents for financial services." The harder task is building systems that navigate complex regulations, manage real-time risk and protect customer assets while improving business outcomes. Integration is one of the challenges it tells teams to expect, and its advice can be read as a series of questions.

**Which legacy obstacles are present?** Financial institutions typically run on decades-old core banking systems that were not designed for real-time AI integration. Anthropic lists four common forms of the problem:

- core banking platform incompatibilities across vendors
- departmental data silos that require cross-system orchestration
- legacy mainframe integration
- real-time synchronization needs for time-sensitive trading decisions

**Does the agent have direct integration with the systems it needs?** Connectivity is the first consideration. If the answer is no, two practical options remain. A team can build custom connectors, typically through APIs or MCP approaches, or it can implement middleware, a layer that bridges the communication gap between systems.

**Is this an early agentic solution?** If so, Anthropic recommends integrating with modern platforms that have APIs and standard protocols.

**Is a connection to legacy systems necessary?** In that case the team needs to develop middleware that translates between the systems. That middleware must maintain transaction integrity and audit trails while it does so.